**Q: First message on the Zoom RTMS signaling socket: which fields? And what does `media_type: 9` mean?**

The first message is SIGNALING_HAND_SHAKE_REQ, `msg_type: 1`, sent once the signaling (control plane) WebSocket opens. In the Zoom plugin's manual RTMS example (anthropics/knowledge-work-plugins) it carries `protocol_version: 1`, `meeting_uuid`, `rtms_stream_id`, a random `sequence`, the `signature` and `media_type`. For Video SDK, the `session_id` goes into the `meeting_uuid` field. The value 9 combines AUDIO (1) and TRANSCRIPT (8).

```javascript
ws.send(JSON.stringify({
  msg_type: 1,                    // SIGNALING_HAND_SHAKE_REQ
  protocol_version: 1,
  meeting_uuid: idValue,          // Works for both meeting_uuid and session_id
  rtms_stream_id: streamId,
  sequence: Math.floor(Math.random() * 1000000),
  signature: signature,
  media_type: 9                   // AUDIO(1) | TRANSCRIPT(8)
}));
```